A `context_token_threshold` of 5,000 makes the Anthropic Python SDK's `tool_runner` (SDK 0.74.1 or later) summarize and clear history once usage passes 5k tokens. The November 24, 2025 Claude Cookbook finds that this works well for support ticket processing. Each ticket's workflow generates substantial tool results, yet tickets are independent: after Ticket A is resolved, its detailed knowledge base searches are not needed for Ticket B.

```python
compaction_control={"enabled": True, "context_token_threshold": 5000}
```

The value was set for demonstration and should be tested per workflow. Server-side compaction is recommended for Opus 4.6.